Before a puzzle magazine prints a new sudoku, someone has to confirm that it has exactly one solution. The magazine's developer wants Claude to write a solver and run it, and has begun sketching a locked-down machine where generated programs could be executed safely.

Claude Platform already provides that machine. The code execution tool lets Claude run code in a secure, sandboxed container. It is a server-side tool, which means it runs on Anthropic's infrastructure. A user-defined tool requires the application to execute each call and return the result, whereas here the developer executes nothing client-side. Including the tool definition in the request's `tools` array is the whole setup, and Claude handles the rest:

```json
{
  "type": "code_execution_20260120",
  "name": "code_execution"
}
```

The container has no internet access, which suits a solver that only needs the grid.